Not logged is the `axt-verify` outcome for an Access Transparency event served on the Activity Feed without `transparency_log_leaf_index`, the event's index in Anthropic's transparency log (beta). The field is absent only while your organization is not enrolled in Access Transparency, or when the event was recorded before your organization's log was created. `axt-verify` reports these events and does not fail the run on them. Review the not-logged list in the run's summary or `--json` output instead of relying on the exit status alone.